# Interim, updated and final captions compared (Zoom Video SDK for Windows)

Live transcription messages in the Zoom Video SDK for Windows do not all carry the same weight. The live transcription guide in the partner-built Zoom plugin, part of the anthropics/knowledge-work-plugins repository on GitHub, distinguishes three types.

| Value | Meaning in the guide |
|---|---|
| `ZoomVideoSDKLiveTranscriptionOperationType_N` | An interim result that may change |
| `ZoomVideoSDKLiveTranscriptionOperationType_Update` | A revision of a result delivered earlier |
| `ZoomVideoSDKLiveTranscriptionOperationType_Complete` | The final result |

According to the guide, interim results make real-time display possible, with the caveat that they may be revised.

Each message reaches the application as an `ILiveTranscriptionMessageInfo` object, and `getMessageType()` returns its `ZoomVideoSDKLiveTranscriptionOperationType`, which tells interim from final. The same object has four other documented methods. `getMessageContent()` supplies the transcribed text and `getMessageID()` a unique ID for the message, both as `const zchar_t*`. `getSpeaker()` returns an `IZoomVideoSDKUser*` for the person speaking, and `getTimeStamp()` returns the timestamp as an `unsigned long long`.

The plugin's C++ example reduces the three types to one boolean. Its `TranscriptionManager` class copies each message into a `TranscriptionMessage` struct and sets a flag:

```cpp
msg.isFinal = (info->getMessageType() == 
               ZoomVideoSDKLiveTranscriptionOperationType_Complete);
```

The flag decides what gets stored. The lambda that the example registers with `TranscriptionManager::SetMessageHandler`, intended for work such as writing to a file or analysis, checks it before saving:

```cpp
if (msg.isFinal) {
    SaveTranscript(msg.speakerName, msg.text);
}
```

As a result, messages of the `_N` and `_Update` types reach the handler but are not passed to `SaveTranscript`; only `_Complete` messages are.